**Approval dialog for a status line delivered by a bootstrap server**

An organization that delivers Claude Desktop on third-party (3P) configuration from a bootstrap server should expect users to approve the status line setting in a dialog before it takes effect. The exception is a device that trusts the server's values without prompting. Organizations that configure the app through a macOS profile or the Windows registry have a formatting rule to follow: the value must be a JSON string. Whichever configuration source holds the other keys is also the place for this one, named `sessionStatusLine`.